**Troubleshooting: a Claude Code hook never fires for a plugin's MCP tool**

*Symptom.* Claude calls the `query` tool of an MCP server called `database-tools`, but a hook with this matcher never runs:

```
mcp__database-tools__.*
```

*First check.* Open `/mcp` and look at the server's entry. Servers that come from plugins carry an indicator saying so. Confirm too that the server is not toggled off there, because toggling off an installed plugin server stops Claude Code from connecting to it while the plugin stays installed.

*Cause.* A matcher built on the bare server key never matches a plugin-bundled server. Its tools carry both the plugin name and the server key, in the form `mcp__plugin_<plugin-name>_<server-name>__<tool-name>`. Characters other than `A-Z`, `a-z`, `0-9`, `_` and `-` are replaced with `_`.

*Fix.* For a plugin named `my-plugin`, match the full name:

```
mcp__plugin_my-plugin_database-tools__query
```

*Where else to look.* The same full name is the one to use in permission rules, in a skill's `allowed-tools` list and in a subagent's `tools` field, so check those for the short form as well.

*A related mix-up.* The server has a separate name from its tools. It registers as `plugin:<plugin-name>:<server-name>`, here `plugin:my-plugin:database-tools`. That colon-separated name goes wherever a configured server name is expected, for example in the `server` field of an `mcp_tool` hook.

*If the server should go away entirely.* Plugin servers are not added or removed with `/mcp` commands. Uninstalling the plugin removes its servers, and installing it adds them.